`Successfully created/updated stack`, printed with your stack's name, tells you that the storage resources deployed. Getting to that message for customer-owned storage on Amazon S3, a feature of Enterprise Frontier Safeguards (beta), takes a short sequence. Put the CloudFormation file in a folder with nothing else in it, run `aws sts get-caller-identity` there, and verify that the result shows the AWS account meant for your bucket. Then run, without changes, the prefilled deploy command from the Claude Console's **Connect storage** dialog.